Before adding anything to Claude, an operations manager likes to see exactly which actions it makes available. His team records demos in Tella, and he wants to know what Claude could change inside a video.

The Tella connector's listing in the Claude marketplace names its tools. The ones for editing include:

```
cut_clip
cut_clip_by_transcript
delete_clip
apply_video_edits
auto_crop
add_zoom
add_layout
add_blur
add_highlight
add_overlay
add_text_overlay
add_sound_effect
```

These names line up with features the listing describes: trimming clips, editing by transcript, and applying zooms, layouts, blurs, highlights, overlays and sound effects. The set includes `delete_clip`, so removal is among the actions. His team makes its requests by chatting with Claude in plain language.